**Credential rules in `custom-connector` (Step 6)**

Step 6 of the `custom-connector` skill, part of Anthropic's Claude for Manufacturing plugin, sets out how a connector to a plant system is granted access. The scope is the narrowest one that does the job. Access is read-only unless a write is genuinely required and has been approved. Authentication uses tokens and OAuth only, never a password. The account is a dedicated integration user and never someone's personal login, so that access can be revoked without locking a person out.